Noor, a front-end designer, pastes two screenshots into Claude Code: the current checkout page and the mockup it should match. She needs to say clearly which picture is which, and she also wants the mockup copied into the project's assets folder.

Since Claude Code 2.1.83, each pasted image inserts a chip of the form `[Image #N]` at the cursor. The chip lets her refer to images by position inside the prompt, placing one where she describes the current page and the other where she describes the target.

The same release let Claude reference the on-disk path of images pasted from the clipboard, for use in file operations. That path is what makes her second request workable, since the pasted mockup can be treated as a file with a location.